A Claude Enterprise organization may want a member to talk to Anthropic's human support team without making that person an Owner. A Primary Owner or Owner can arrange this by naming the member a designated support contact, after which chats with the AI agent Fin offer them the choice of waiting for a human. Admins and Owners retain human access by default. Members outside these groups stay with Fin and rely on a Primary Owner, an Owner or one of the support contacts to escalate for them.